Half-price processing is available on the Claude API for work that can wait. Suppose a developer has thousands of articles to summarize and needs none of the summaries right away. Those Messages API requests can be submitted together and processed asynchronously, costing 50% of what standard pricing would charge. The feature that does this is the Message Batches API, reached at `POST /v1/messages/batches`.